**Can I stream the agent's thinking token by token, the way I stream its reply, in Managed Agents?**

No. On a Claude Managed Agents (beta) session stream that opts in with `event_deltas[]`, the type of the previewed event decides which deltas follow its `event_start`.

An `agent.message` preview streams `content_delta` fragments inside `event_delta` events, which is how you show a reply as it is written. An `agent.thinking` preview is start-only: it signals that the agent has begun extended thinking, no `event_delta` events follow, and the buffered (final) `agent.thinking` event with the same id concludes it. That final event is a progress signal as well and carries no thinking content, so use the pair for something like a "thinking" indicator.